Claude's prompt cache behaves like a lookup table. Each entry pairs a piece of input content, such as a user message asking for a summary of a long text, with the work saved from processing it. That work covers tokenizing (breaking text into smaller units), embedding (creating a mathematical representation for each token) and adding context from surrounding text. If the same content appears again, Claude reuses the saved work. Only an exact match counts.